**Briefing: Hex's dreaming infrastructure at Code with Claude**

A Code with Claude session listed on claude.com covers the dreaming infrastructure of the company Hex. The session's page address, https://claude.com/code-with-claude/session/sf-ext-do-agents-dream-of-data-models, gives its title as "Do agents dream of data models."

According to the session description, the infrastructure performs a transformation with three identifiable parts:

- **The input** is end-user agent interactions, meaning the interactions that end users have with agents.
- **The output** is data context, which the description qualifies with two words, "trusted" and "governed."
- **The validation** comes from the data team, which the description names as the party that validates the resulting context.

In the description's exact words, "Hex's dreaming infrastructure transforms end-user agent interactions into trusted, governed data context validated by data team." The term "dreaming infrastructure" is therefore Hex's system for turning those interactions into context that a data team has validated.

The listing also characterizes the session itself. It calls the content "Extremely practical for building dreaming systems, including missteps." That rating of practicality is the session description's own claim, and it signals that the session addresses things that went wrong along with how to build such systems.